**Cowork's "Act without asking" mode**

"Act without asking" is a mode in Cowork that allows members of an organization to let Claude act without asking for approval. It can be enabled or disabled for the organization as a whole. The Claude API's compliance activities feed, `GET /v1/compliance/activities`, records enabling it as `org_cowork_act_without_asking_mode_enabled` and disabling it as `org_cowork_act_without_asking_mode_disabled`. After the mode is disabled, members can no longer let Claude act without asking for approval.